**Q: One of our plugin marketplaces used to vanish from the list in Claude Desktop. Now it appears, but with a configuration warning. It's set to `required`. Why the difference?**

Claude Desktop v1.46388.1 (2026-09-04) changed how third-party (3P) deployments handle unpinned entries in `allowedPluginMarketplaces`. The change affects entries set to `auto_install` or `required` that have no pinned commit SHA, or that have no `manifestSha256` when the marketplace uses a `url` source.

Such entries were previously removed from the marketplace list. The release changed them to show as available with a configuration warning. Check whether your entry is missing its pinned commit SHA or, for a `url` source, its `manifestSha256`.